**Can PR Review Toolkit agents run at the same time?**

They can. The README for Anthropic's PR Review Toolkit plugin says you may request several agents either in parallel or one after another. Parallel is the faster option, and you ask for it in plain language:

```
"Run pr-test-analyzer and comment-analyzer in parallel"
```

A sequential run is the choice when the result of one review informs the other. The README's example of that is:

```
"First review test coverage, then check code quality"
```

In the parallel example, pr-test-analyzer is the agent that examines test coverage, and comment-analyzer checks whether code comments are accurate.